Stage lighting at a regional theater runs from software written by its technical director, who now wants Claude to suggest cue changes during rehearsals. She insists on owning every step: her code decides what Claude sees, pauses for her approval, and chooses when to ask again.

Anthropic offers two ways to build with Claude, and this need points to the Messages API. It gives direct model prompting access and is best for custom agent loops and fine-grained control. Her program writes the loop, assembles `messages` and makes each call, for example in Python:

```python
import anthropic

message = anthropic.Anthropic().messages.create(
    model="claude-opus-5-6",
    max_tokens=1024,
    messages=[{"role": "user", "content": "Suggest a lighting cue for the storm scene."}],
)
```

The other option, Claude Managed Agents, is a pre-built, configurable agent harness that runs in managed infrastructure. It is best for long-running tasks and asynchronous work, which is not the situation of a director approving cues one at a time.